To help support staff answer "why did the agent ask me that?", a genealogy service records the reasoning behind permission decisions. Its developer wrote a strict `switch` that throws on any value outside a fixed list.

On Claude Managed Agents, the data to record is `event.evaluation` on a tool-use event (`agent.tool_use`, `agent.mcp_tool_use` or `agent.custom_tool_use`). Its `type` and `reason_code` are worth logging for audit. For calls the server denies under the `auto` permission policy, `evaluation.evaluated_permission.reason_code` is `'high_risk'` or `'indeterminate'`.

The throwing default should go. Clients are expected to tolerate a `type` or `reason_code` they don't recognize, branching on known values and passing unknown ones through. A TypeScript label helper can do that:

```ts
function label(reasonCode: string) {
  if (reasonCode === 'high_risk') return 'High risk'
  if (reasonCode === 'indeterminate') return 'Indeterminate'
  return reasonCode // unrecognized: pass it through
}
```